To shorten its login links, a ferry-booking site plans to store each login request as a file on its own server and hand Claude only the file's address.

That design doesn't work with signing in with Claude (beta). `auth.claude.com` doesn't fetch an authorization request from a URL that the developer hosts, which is why the discovery document sets `request_uri_parameter_supported` to `false`. The flag doesn't rule out a pushed authorization request (PAR), which does move the parameters out of the link:

1. Send the authorization parameters in the body of a request to `https://auth.claude.com/v1/oauth/par`.
2. Take the `request_uri` value that the PAR endpoint returns.
3. Put that value in the authorization URL at `https://auth.claude.com/oauth/authorize`.

Following a pushed request is the only time that the site sends `request_uri`.